**Design note: one message history for text and tool parts with Claude on Amazon Bedrock**

*Context.* A Python application talks to Claude through the Amazon Bedrock Converse API and keeps the conversation in a `messages` list. Without tools, each turn is a string. Tools change that, because the application takes on a short sequence of duties whenever Claude requests one. It extracts the tool information from the `toolUse` part (the structured request naming a tool and its arguments), runs the actual function, and replies with a ToolResult message accompanied by the complete conversation history.

*Problem.* Some turns in that history are lists of parts. Claude's assistant turn holds text plus a `toolUse` part, and the following user turn holds a ToolResult part. Both roles therefore need a helper that accepts either form of content.

*Decision.* Each helper tests `isinstance(content, str)`:

```python
def add_user_message(messages, content):
    if isinstance(content, str):
        user_message = {"role": "user", "content": [{"text": content}]}
    else:
        user_message = {"role": "user", "content": content}
    messages.append(user_message)
```

The companion `add_assistant_message` is identical apart from using `"role": "assistant"`. Plain strings become a single text part, while a ready-made list of parts is appended as it is.

*Consequences.* A typed question such as "What time is it?" goes in as a string. Claude's multi-part reply goes in as its parts list, which preserves the `toolUse` part in the history. The application must also keep the `toolUseId`, the unique identifier inside that part, since it is needed when the tool result is sent back to Claude.